An online furniture shop uses self-hosted Claude Managed Agents to draft replies to order questions. Its engineer has loaded a database backup and swapped it in, and the instinct is to bring the whole stack up at once so the support queue moves again.

The restore procedure calls for a narrower first move: start the old release's server (the release that the backup came from) without its sandboxes. The restored records show agents, environments, vault credentials, sessions and environment keys as they stood at backup time, and a server running alone lets the engineer correct them first. Starting the sandboxes comes later, and that step permanently deletes the `/workspace` files of sessions created since the backup.

The version matters too. If the old release is earlier than 0.16.0, it has earlier service and command names, and the engineer uses those from this step onward.